# Which policy a Claude Code session obeys under a gateway sign-in

An organization can hand settings to Claude Code through several channels. The Claude apps gateway serves managed policies from the `managed` section of `gateway.yaml`. A device can also hold a policy delivered by MDM or a local `managed-settings.json` file, and an application that embeds Claude Code can pass in policy of its own.

The gateway's policies reach Claude Code sessions that use a gateway sign-in. Interactive terminal use is only one case: non-interactive `claude -p` runs and Agent SDK sessions receive the same policies. A signed-in session depends on the gateway when it starts, and it exits with an error if the gateway can't be reached at that moment.

When gateway settings and local settings are both present, the gateway's rank first. The local sources are largely set aside: while the gateway delivers settings, Claude Code's default is to ignore most keys in the MDM policy and in `managed-settings.json`. Some keys are exceptions that Claude Code reads from every admin source, among them the sandbox lock keys, `forceRemoteSettingsRefresh` and `env`. A sandbox lock in a device's `managed-settings.json` is therefore still read after the developer signs in through the gateway, while most keys next to it are not.

Embedding hosts follow a separate rule. A host such as Claude Desktop can supply policy to Claude Code through the SDK option `managedSettings`. Administrators who want to limit what a host supplies can restrict it with the `allowManaged*Only` locks.